Boston Consulting Group (BCG) said in Anthropic's 2026 State of AI Agents report that getting business impact from agents requires multiple changes happening simultaneously. Workers at all levels will need to reskill so that they can collaborate with agents. Quality controls and managerial systems, BCG said, also need to evolve to handle non-human work product.